`phone:read:list_call_pickup_groups` is the Zoom Phone granular OAuth scope for the endpoint "List group call pickup objects". It is listed in two forms:

```
phone:read:list_call_pickup_groups:admin
phone:read:list_call_pickup_groups:master
```

This scope is separate from `phone:read:call_pickup_group`, which belongs to the endpoint that gets a single call pickup group by ID. Both mappings appear in the Group Call Pickup table of the granular scopes reference in the partner-built Zoom plugin, part of the anthropics/knowledge-work-plugins repository.